Mei is a data analyst who commits her scripts only occasionally and keeps a sticky note of Git commands beside her monitor. Merge conflicts still send her to a colleague's desk. With Claude Code running in her project's terminal, Git operations become a conversation. She can check her work and save it with two plain prompts:

```text
what files have I changed?
```

```text
commit my changes with a descriptive message
```

More involved operations are requested the same way. Mei can write "create a new branch called feature/quickstart" to get a branch, "show me the last 5 commits" to look at recent history, or "help me resolve merge conflicts" when two sets of edits collide. She states the outcome she wants rather than the Git syntax.